A change ticket lands with Anneke, a network administrator at a publishing house. The platform team is putting a Claude Code sign-in service on their Google Kubernetes cluster behind a private HTTPS entry point, and they ask what network pieces she has to prepare.

The service is Claude apps gateway, and on Google Kubernetes Engine (GKE) its front end is an internal Ingress of class `gce-internal`. That Ingress needs two things from Anneke. The first is a proxy-only subnet on the VPC, in the same region as the deployment. The second is a firewall rule that allows traffic from that subnet to port `8080` on the gateway pods, the port set as `listen.port` in the example `gateway.yaml`. Google's internal Ingress guide describes how to create both.

She also hands back the subnet's CIDR, which goes into `listen.trusted_proxies` together with the Ingress's IP address.